**Replacing a hand-written retry for declined requests**

A fiction-writing app sometimes has a request declined by the safety classifiers that some Claude models use. The developer wrote a loop that notices the decline, swaps the model name and sends everything again. He would prefer not to maintain it.

Claude Platform offers two ways to retry a refused request. With server-side fallback, the API does the work: it retries on a fallback model within the same call and returns one response, so the app makes a single call. With client-side fallback, a middleware in the Anthropic SDKs does the work: it retries the refused request on the fallback models that you list. Middleware here means an SDK hook that runs around each request.

The choice comes down to where the retry happens, either inside the API or inside the SDK in his application.